Trying to transform every part of a business with AI at the same time is the approach that Anthropic advises against. Its alternative is to start with a small number of clear pilot projects tied to business objectives. The places to pilot are those where AI can make a meaningful improvement, judged by the pain points the company has now and by the potential for improvement that lasts. This advice on setting an AI strategy comes from Anthropic's Enterprise AI Transformation Guide.